Black/isort and Ruff are the Python formatting tools covered by the claude-automation-recommender skill in the claude-code-setup plugin. Black/isort is detected from a `pyproject.toml` with black/isort, a `.black` file or `setup.cfg`, and the recommendation is a Claude Code PostToolUse hook that formats Python files. Ruff is detected from `ruff.toml` or a `pyproject.toml` containing `[tool.ruff]`, and the recommendation is a PostToolUse hook that both lints and formats.